To teach Claude Fable 5.2 a house style, a product-description generator opens each request with hand-written sample exchanges. The developer copied a live-traffic template, so each sample includes an expiring note such as "Mention the material first," and the outputs show no sign of it.

The template produced turn-scoped system messages (`clear_at: "next_user_message"`, a Messages API beta using the header `mid-conversation-system-clear-at-2026-08-21`). Their text reaches the model only while no user message follows. In few-shot examples, or a transcript brought from another system, a note with an assistant turn and a user message after it is cleared from the outset and never renders. If Claude should read it, leave `clear_at` unset so it renders on every request; otherwise omit the message. That freedom covers only history you author. When resending a conversation containing thinking blocks that Claude returned, keep every message exactly as it was, including `clear_at`.